Legacy zero data retention (Legacy ZDR) can fail to arrive in a new internal organization, the one a company uses for staff access to Claude, if an admin acts there too soon. Three actions stop the copy when taken before Legacy ZDR is on: setting up Enterprise Frontier Safeguards (EFS, in beta), setting up a customer-managed key, and turning off Anthropic Human Review. Configuring EFS in a new workspace of that organization is therefore a step for after Legacy ZDR is on.